The "Claude Pro" card can appear in the Settings of Claude for Android in place of the "Want more Claude?" card. It carries a button whose label starts with "Get Pro plan." Tapping that button takes the user straight to the payment instructions for the in-app purchase, and the separate step of choosing monthly or annual billing is skipped.